How does a login server come to trust statements signed by a fleet of agents? A developer at a solar panel monitoring company is stuck on that point. Her agents run on a self-hosted Claude Managed Agents deployment, which signs workload authorization grants, and a fresh Keycloak realm is waiting to accept them.

The link is an identity provider entry in the realm that stands for the deployment. She sets it up in this order:

1. Add an identity provider of the type **JWT Authorization Grant**.
2. Give it the deployment's issuer URL.
3. Turn off **Use JWKS URL**.
4. Paste the deployment's key set into **Validating public key**.

Since the key set is pasted in, a new one needs manual work. She replaces it at once in the provider and in the deployment's client, then clicks **Save** on that client's **Settings** tab, or a removed key can keep working.